A developer whose Zoom integration returns an OAuth error numbered from 4700 to 4741 is looking at one of the common Zoom OAuth error codes. Details on a particular code belong in the complete error reference, `references/oauth-errors.md`, inside the OAuth skill of the partner-built Zoom plugin for Claude. Both the 4700-4741 range and the pointer to that reference file come from the skill's troubleshooting page titled "Scope Issues" (`scope-issues.md`), which is part of Anthropic's knowledge-work-plugins repository on GitHub.